**Questions and answers on the WordPress Lead Generation & CRO - Automations.app skills**

*Which skills come with the plugin?*
WordPress Lead Generation & CRO - Automations.app, listed in the Claude marketplace, includes six: wordpress-lead-generation-audit, wordpress-blog-traffic-lead-capture, wordpress-contact-quote-form-optimizer, wordpress-lead-follow-up-builder, wordpress-lead-quality-attribution and wordpress-missing-leads-troubleshooter.

*What does wordpress-lead-generation-audit work on?*
It audits an exact public URL belonging to a WordPress service, SaaS or publisher site. The aim is to diagnose why that URL is not bringing in quote requests, demo bookings or subscribers. The skill then ranks conversion friction, the obstacles standing between a visit and an action, based on page evidence.

*How does the plugin handle blog readers?*
That is the task of wordpress-blog-traffic-lead-capture, which converts WordPress blog traffic into relevant opt-ins. According to the listing it can use four devices: a URL-specific lead magnet (an offer made in return for signing up), an inline signup form, a contextual call to action, or an exit-intent popup (one triggered when a visitor appears to be leaving). It also compares offers and placements.

*How do those two skills differ?*
The audit skill is diagnostic and covers service, SaaS and publisher URLs, explaining why conversions are missing and ranking the causes. The blog skill is focused on blog traffic and on the opt-in offers and placements that could turn that traffic into signups.